# Decision Guide: Building on the Official MCP Registry API

A team that is writing a Model Context Protocol (MCP) client or a sub-registry (a service that further distributes server metadata) may want to consume the official MCP Registry, the open catalog and API for publicly available MCP servers. The Registry Working Group's charter states what the group is aiming for. Its success criteria are targets, so they show direction and not finished work.

**If the product depends on the service being reachable:** the stated target is uptime of at least 99.9% for the registry, backed by monitoring and alerting that run automatically. The matching work item, "Uptime & monitoring automation", is listed as Planned for Q2 2026.

**If the team wants a stable contract:** the group's goal is a Registry API v1 specification that is finalized and stable. The API is defined by an OpenAPI spec that describes how any registry, official or private, exposes server metadata. "Registry API v1 GA" is listed as Ideating, with its target date TBD.

**If the team would prefer a library:** success means that at least one client SDK exists for registry consumers. The criterion accepts either a generated SDK or a maintained one. "Client SDK generation / publication" is listed as Ideating for Q3 2026.

**If the product is a sub-registry:** this use is one that the group wants to see. An active ecosystem of sub-registries consuming the official registry API is itself one of the criteria.

**If the plan is to deploy the registry codebase privately:** that plan has no backing from the group. The codebase supports the official instance only and is not intended for external deployments, and the group makes no commitment to an enterprise-ready or reusable implementation.